Some automated jobs have no identity provider, and some tools accept nothing except a key. When either one needs to manage a Claude Console organization, the fitting credential is a secret that is stored and that is owned by the organization instead of an individual. That credential is the Console Admin API key.